A ferry operator keeps one workspace for staging and another for production. Its developer opens a session in production to test a timetable agent, and the private link to the sailing-schedule server, set up in staging last week, isn't offered as a choice.

That link is an MCP tunnel, a Claude Platform feature in research preview. The agent's MCP server picker lists a tunnel only when two things are true: the tunnel is in the session's workspace, and it has at least one active certificate. Here the first condition fails, so the developer should open the session in staging, the workspace where the tunnel was created. If the tunnel were missing there as well, the cause would be the lack of an active certificate, and registering a CA certificate would make it appear.